Wen is writing a handler for the message an MCP server sends when a background job is ready to be checked. The handler reads the identifier from the top level of the parameters and always finds nothing.

The identifier is nested deeper. In SEP-1686 (Tasks, created 2025-10-20), the historical record of the experimental tasks feature in the `2025-11-25` Model Context Protocol specification, the `notifications/tasks/created` notification has otherwise empty params. The task ID travels in `_meta`, under the `modelcontextprotocol.io/related-task` key:

```json
{
  "jsonrpc": "2.0",
  "method": "notifications/tasks/created",
  "params": {
    "_meta": {
      "modelcontextprotocol.io/related-task": {
        "taskId": "786512e2-9e0d-44bd-8f29-789f320fe840"
      }
    }
  }
}
```

Wen's handler should read `taskId` from that nested object. The key differs from `modelcontextprotocol.io/task`, which is used to augment the original request. The draft specification moves tasks out of the core protocol and into the `io.modelcontextprotocol/tasks` extension (SEP-2663).